"Our irrigation-advice service already gets an identity from SPIRE. Where do I tell Anthropic to accept it?" asks an engineer at a farm-software startup. SPIRE is the reference implementation of SPIFFE, a standard for workload identity, and it issues signed tokens called JWT-SVIDs.

The answer is Workload Identity Federation, which lets the service exchange its JWT-SVID for an Anthropic access token to call the Claude API. Setup starts in the Claude Console:

1. Open the Workload identity page at `platform.claude.com/keys/workload-identity`.
2. Click **Connect workload**.
3. Select **Custom OIDC**.

The wizard then creates three resources. It registers a federation issuer (the token issuer that Anthropic validates against), creates a service account, and creates a federation rule that maps the matching SPIFFE ID to that account. If the startup prefers scripted setup, it can send the same values to the Admin API instead.